**Our busiest Slack channel uses Claude all day and the Claude Tag usage page says $0.00. Is the report broken?**

Check whether a promotional credit covers that usage. The usage page at `claude.ai/admin-settings/usage/claude-tag` shows how much each channel has spent against its limit in the current billing period. Usage covered by a promotional credit isn't counted there and shows as $0.00.

To see what the work costs at list price, open the **Spend by channel** table at `claude.ai/analytics/claude-tag`, the Claude Tag section of the Analytics dashboard. It shows list-price spend including the usage that a credit covered. The analytics page has no controls, so return to the usage page to change a limit.